**Q: So each scenario in the initiating-coverage report needs its own probability and its own per-share values, not just a narrative?**

Correct. Task 5 (Report Assembly) of the initiating-coverage skill, in the equity-research plugin of Anthropic's anthropics/financial-services repository, says the Scenario Analysis must have specific parameters for each scenario. Every case states a probability, key assumptions and a rationale. It also gives three per-share figures: a DCF (discounted cash flow) value, a trading comps value based on comparable companies, and a target.

Scenario Analysis has four parts: a Bull Case of 500-700 words, a Base Case of 300-500 words, a Bear Case of 500-700 words and a Scenario Comparison of 200-300 words.